A mainframe program or a production-only system can reach PARTLY PROVEN at best in Claude Code's Code Modernization plugin, because code that cannot be run locally leaves recorded outputs as the only check on old behavior. PARTLY PROVEN, which states what is missing, is one of three outcomes. The others are PROVEN and NOT PROVEN, the latter meaning that nothing ran, something differs, or a test fails. Every module receives exactly one of them, calculated by `scripts/proof_pack.py`.